Three supervision models are on offer when the cold-start interview of Anthropic's legal-clinic plugin asks a clinical professor how they want to supervise. The professor picks one at setup and can switch afterwards. The choice is stored as the supervision style in `~/.claude/plugins/config/claude-for-legal/legal-clinic/CLAUDE.md`. Only one value, "formal review queue", turns on the professor's approval queue for student output. With any other value that queue lies dormant, which is why the `supervisor-review-queue` skill that runs it is labeled optional.